"We have never seen a 400, so our history handling must be fine" is an unsafe conclusion for an application that replays Claude thinking blocks. Its edits to earlier turns may simply have gone unnoticed, and rejections can begin at a later date. The dependable options are to find those edits and remove them from the code, or to stop relying on the default for the preserved-thinking prefix check. The second option means giving an explicit value to `prefix_mismatch_behavior`.